**Matching a startup-check address to its DNS service**

*Sandbox refused to start over `169.254.169.253`. What is that? Self-hosted Claude Managed Agents, `closed` mode, Kubernetes.*

That address is Amazon VPC's DNS. A sandbox doesn't start if it can connect to an address that should be blocked, and in `closed` and `gateway` egress modes it tests each of these DNS addresses on TCP port 53:

| DNS service | Addresses |
| --- | --- |
| Amazon VPC's DNS | `169.254.169.253`, `fd00:ec2::253` |
| Azure's DNS | `168.63.129.16` |
| LocalDNS on Azure Kubernetes Service (AKS) | `169.254.10.10`, `169.254.10.11` |
| Google Cloud's DNS | `169.254.169.254` |
| NodeLocal DNSCache | `169.254.20.10` |

Several of these look alike, so compare the digits carefully. Amazon's IPv4 address ends in `.253`, while Google Cloud's ends in `.254`.